**Clearing out an inherited set of carve-outs**

A developer taking over administration at a climbing-gym chain finds that some teams' prompts skip the company's checking server, and wants everyone covered again. The chain uses Inference hooks on Claude Enterprise, which hold prompts for an AI security server's allow or deny verdict.

All role scoping sits under **Who is inspected**, behind a single switch, **Limit by role**. Turn it off and confirm. That one action removes each excluded role and turns off **Only selected roles**, so everyone is inspected.

If scoping is wanted later, turning the switch on sets **Inspect** to **Everyone except excluded roles**. The exclusion list is empty by default, and while it is empty every governed request is inspected. The exception is when **Inspect** is set to **Only selected roles**, which limits inspection to the roles chosen.